"Set up your organization" is the one-time step that opens every path to offering Enterprise Frontier Safeguards (EFS) to customers, a beta feature for companies that serve Claude to others. It covers the terms, the bucket that receives safety data, and the workspaces. What follows depends on two answers. The first is whether the offering is promptable, meaning that end users can send open-ended prompts and get open-ended output. The second is whether the company or the customer holds the key and bucket.